Cloud sessions and Remote Control, two Claude Code features, are covered by a Business Associate Agreement (BAA) executed with Anthropic only after two steps are complete. The unified HIPAA configuration must be applied, and an Owner must have the feature turned on. Until both are in place, the BAA does not reach cloud sessions or Remote Control.